**What does `mode="auto"` do on the Python MCP `Client`? Is it something special I have to opt into?**

It is the SDK's default. With `mode="auto"`, the `Client` in the Python SDK for the Model Context Protocol (MCP) probes `server/discover` first and falls back to the 2025-11-25 handshake.

The "Build an MCP client" tutorial (docs version 2026-07-28, which requires Python MCP SDK 2.4.0 or higher) still writes the setting out explicitly. Here `server_params` is a `StdioServerParameters` object describing the command that starts the server:

```python
Client(
    server_params,
    mode="auto",
    client_info=Implementation(name="mcp-client-python", version="1.0.0"),
)
```

Once connected, `protocol_version` on the client shows which protocol version was agreed with the server.